A grocery chain's weekly sales summary, generated through the Claude Messages API, failed on Sunday night, days after the security team restricted which networks can use the company's keys. Daily traffic had looked fine. The log shows a 403 `permission_error` with this message:

```
Your IP address isn't in this organization's allowed range.
```

This is how IP allowlisting (beta) rejects a Messages API request from an unlisted address. The fix is to add the public address of the machine that runs the weekly job.

After turning on the allowlist, watch applications for 403 `permission_error` responses long enough to include jobs that run only daily or weekly, and add any address that was missed. A Claude Enterprise organization has one more check: ask users on each network to confirm that they can still open Claude.